**Q: One of my engineers has the Developer role in our Claude Console organization. I remember that role only seeing usage, so do I have to look up costs for her?**

That restriction ended on June 23, 2025. Since then, Claude Console users with the Developer role can open the Cost page themselves. Your memory matches the earlier setup, in which the Developer role had access to the Usage page but not the Cost page.

The Usage page also became more detailed on May 22, 2025. It gained minute-level and hour-level granularity, and it began showing 429 error rates, where 429 is the Claude API's `rate_limit_error`. Your engineer can therefore review costs, fine-grained usage and rate limit error rates with the role she already has.